A pull request for a farm-equipment parts catalog adds a region name to the Claude settings. Its author copied the region that the catalog's database runs in, assuming that every cloud dependency needs one. The reviewer wants to know whether to approve the line.

The catalog is a C# service that uses `AnthropicGoogleCloudClient`, the beta client for Claude Models on Google Cloud (Anthropic managed). This is the Anthropic-operated Claude API reached through a Google Cloud project, and it is separate from Google's Vertex AI. It has a location setting, read from `ANTHROPIC_GOOGLE_CLOUD_LOCATION`. The default is `global`, and the location should stay at `global`.

The reviewer should ask for the region line to be removed, since an unset variable already gives the right value. A team that lists every setting explicitly can write:

```bash
export ANTHROPIC_GOOGLE_CLOUD_LOCATION="global"
```